Marek runs platform monitoring for a logistics firm. His dashboard counts how many times Claude calls a model for each request staff type in Excel, and the total looks too low.

His data comes from the Claude for M365 add-in (Excel, PowerPoint, Word, Outlook), which can send traces to a custom OpenTelemetry collector. The option is open to Claude Enterprise organizations and to direct-provider deployments on Amazon Bedrock, Google Cloud Vertex AI, Microsoft Foundry, or an LLM gateway. Marek counts `agent.stream` spans. There is one per model API call of the main conversation, with SpanKind `CLIENT`, and each is a child of `agent.query`, the root span of a user turn.

Model requests that tools make by themselves appear as `agent.subagent_stream` spans instead, so he adds those. A few requests, such as the check of a memory before it is saved, have no span at all.